**Explaining a transaction to a reader without accounting knowledge**

"Sent", "received", "paid as gas" and "swapped X for Y" are the kinds of phrases to use when describing a blockchain transaction to a person who knows crypto but has no accounting background. Terms like "balanceFactor" (the TRES field where `1` means inflow and `-1` outflow), "sub-transaction" and "FIFO" are to be left out as jargon. This guidance on tone is what tres-tx-story, a skill in the TRES Finance plugin for Claude Code, gives Claude for the explanation that follows its diagram.